# Choosing a `display` value for Claude's thinking blocks

In the Claude Messages API, `thinking.display` picks the text that thinking blocks contain. Thinking blocks come in two kinds, reasoning blocks and progress update blocks, and each of the four values fills them differently.

Cost is not part of this decision. Your bill, the content Claude generates and the signature are the same under every value. You can also switch values from one request to the next.

**Do you want to show no thinking text?** Choose `"omitted"`. Both kinds of block arrive empty. Because a stream carries no thinking text, the answer begins sooner. No beta header is involved.

**Do you want readable text for all thinking?** Choose `"summarized"`, which also works without a beta header. Reasoning blocks and progress update blocks each carry summary text. One limit matters for interfaces: nothing marks a progress update as different from reasoning.

**Do you want progress updates only?** Choose `"updates"`. Reasoning blocks are left empty, and progress update blocks carry summary text. Send the `thinking-display-updates-2026-08-18` beta header.

**Do you want titles in place of summaries?** Choose `"titles"`. If you stream, a reasoning block holds zero or more thinking titles. A progress update block holds one title at most. Send the `thinking-display-titles-2026-12-01` beta header.

| Need | Value | Beta |
| --- | --- | --- |
| Earlier start to a streamed answer | `"omitted"` | No |
| Summaries in both kinds of block | `"summarized"` | No |
| Summaries of progress updates alone | `"updates"` | Yes |
| Titles | `"titles"` | Yes |

```json
{"thinking": {"type": "adaptive", "display": "updates"}}
```